**Listener events in the Claude Agent SDK email-agent demo**

The `event` field of a listener's `config` in the email-agent demo (anthropics/claude-agent-sdk-demos, TypeScript) selects what triggers that listener, an event-driven script with a handler function. Six values are available:

- `email_received`: a new email arrives
- `email_sent`: the user sends an email
- `email_starred`: an email is starred
- `email_archived`: an email is archived
- `email_labeled`: a label is added to an email
- `scheduled_time`: a time-based (cron) trigger